The CMS Coverage connector for Claude connects to the CMS Coverage API v1. Through that API it retrieves policy documents, contractor information, billing codes, medical necessity criteria and revision histories for Medicare Part B coverage directly from the official repository of the Centers for Medicare & Medicaid Services (CMS). The returned data may be governed by third-party license agreements. By connecting to the server, a user agrees to abide by any of those agreements that apply.